**Q: I'm looking for a large-company example of Claude Managed Agents outside of pure coding. What did Rakuten build, and how long did it take them?**

According to Anthropic, Rakuten used Claude Managed Agents to ship enterprise agents across four areas: product, sales, marketing and finance. The agents plug into Slack and Teams. Employees assign them tasks and get back deliverables such as spreadsheets, slides and apps. On timing, Anthropic reports that each specialist agent was deployed within a week. Rakuten appeared as one of the customer examples in Anthropic's April 8, 2026 announcement of Managed Agents.